**RBAC Groups with Claude Code managed settings: the list endpoint**

The Claude Code Managed Settings API is a beta part of the Claude API, offered only to Claude Enterprise organizations. One of its endpoints reports which of the organization's RBAC (role-based access control) Groups have Claude Code managed settings, and how those groups rank against each other:

`GET /v1/organizations/claude_code/managed_settings/rbac_groups`

The groups come back in precedence order, with the highest first. The result is an index and does not hold the configuration itself. An entry identifies a group and gives its status and two timestamps, while the settings that the group uses are absent from it.

Two rules decide what appears in the list. A group that has been deleted stays listed as long as it still has settings. The default settings are never listed.

The response body has two fields. `data` is an array of `BetaClaudeCodeRBACGroupManagedSettingsSummary` objects, and `next_page` is the token for fetching more results. A summary object looks like this:

```json
{
  "created_at": "2019-12-27T18:11:19.117Z",
  "rbac_group_id": "rbac_group_012rppKaSVsmTo6NqRDXQXNF",
  "rbac_group_status": {
    "type": "active"
  },
  "type": "claude_code_rbac_group_managed_settings_summary",
  "updated_at": "2019-12-27T18:11:19.117Z"
}
```

The top-level `type` always has the value `claude_code_rbac_group_managed_settings_summary`, and every `rbac_group_id` begins with `rbac_group_`. The `rbac_group_status` field is an object with its own `type`, which takes one of three values. It is `active` when the group is still among the organization's RBAC Groups, `deleted` when it no longer is, and `unknown` when the API cannot check at the moment of the request.